An organization on the Claude Enterprise plan that wants its Claude member list and groups to follow its identity provider (IdP) can connect the IdP through the WorkOS integration. Once connected, the organization receives the members in its SCIM directory, plus whichever SCIM groups were pushed from the IdP to WorkOS. The feature that keeps membership and groups aligned this way is called SCIM provisioning.